**Q: "Watch this week" versus "Start here" in an On-Call Kit handoff: difference?**

Both are parts of the channel message defined by the `handoff` skill in Anthropic's On-Call Kit, and they answer separate questions for the incoming on-call.

"Watch this week" is about what might go off. It lists the 1–3 things most likely to page you, each with the reason why and a link to its pattern, which is either a tag in `lessons.md` or a reference file.

"Start here" is about what to pick up first. It names exactly one thing, the single highest-priority open item, together with its current state and the next action.